**A new matching channel that Claude didn't join**

When a new Slack channel's name fits a Claude Tag auto-join pattern and Claude still hasn't joined, check whether the channel's workspace inherits the off setting from the **Slack** page. In that state the pattern doesn't bring Claude in. Adding the channel takes two manual actions: an invitation to Claude inside Slack, and the channel's own switch. That switch is **Enable Claude Tag in this channel**, located at the top of the **General** tab on the channel's page under **Claude's access > Channels**.